**A recording that might miss the opening**

Fatima records Claude's streamed responses so that her test suite can replay them. Her recorder is a listener, `stream.on('streamEvent', …)`, and a colleague asks whether it captures anything sent at the very start.

It does not. On a `MessageStream` in the Anthropic TypeScript SDK, `streamEvent` hands its listener each event together with a snapshot, the message accumulated so far. For anything that arrives before `message_start` there is no snapshot yet, so the listener is not called. Both `for await` and `.toReadableStream()` do yield those early events, so Fatima switches her recorder to a loop.

```ts
import Anthropic from '@anthropic-ai/sdk';

const anthropic = new Anthropic();

const stream = anthropic.messages.stream({
  model: 'claude-sonnet-5-6',
  max_tokens: 1024,
  messages: [{ role: 'user', content: 'Say hello.' }],
});

const recording = [];
for await (const event of stream) {
  recording.push(event);
}
```